Birdwatchers using a field-notes app want to send photos to an identification agent. The app's developer has already deployed the agent server and assumes that somewhere to keep the pictures came with it.

It didn't. On a self-hosted Claude Managed Agents server, the Files API, which lets clients upload an image or document once and show it to an agent by its ID, is in preview and stays off until the operator provides a file store. The file store is where each file's contents are held, and it takes one of two forms:

- **A bucket,** on Amazon S3, Google Cloud Storage or Azure Blob Storage.
- **A directory,** for servers that run on one host.

If the app's servers all run on a single machine, a directory is an option. If they are spread over several hosts, the developer creates a bucket and names it in the server's configuration.